A translation agency benchmarks five Claude models on poetry with one identical request body. Results are uneven: some runs reason first, and one returns a 400.

```text
adaptive thinking is not supported on this model
```

The request setting for Claude's reasoning before it answers is the `thinking` field, and what each value does is specific to the model handling the request. Leaving the field out isn't uniform either, because on some models thinking is off until `thinking` is set.

The benchmark should build the setting per model. It reads `capabilities.thinking.types` from the Models API to see which values a model accepts. A model that returns this error has only extended thinking, which is deprecated, so the agency moves to a model with adaptive thinking or uses extended thinking until it does. Adaptive thinking takes no `budget_tokens`; the developer removes that parameter and sets effort instead.